# Design note: user profiles for Enterprise Frontier Safeguards customers

**Scope.** This note covers how a platform that offers Enterprise Frontier Safeguards (EFS) on Claude Platform models its customers. A user profile is the record that Anthropic approves for EFS. A mark is the platform's statement that the customer behind the profile is eligible.

**One profile per customer.** Each customer gets a single user profile, and its ID is stored with the platform's customer record. A customer who serves Claude to their own customers is the exception and gets two user profiles.

**Marking is a required step.** A match on Anthropic's eligibility list does not grant EFS approval, so provisioning always marks the profile as eligible.

**No reuse.** A mark covers one customer only. A profile is therefore never reassigned or shared with a second customer.

**Stability.** The customer's user profile shouldn't change. Where a change is necessary, the limit is one change in any 30-day period.

**What a mark asserts.** Marking tells Anthropic two things: the platform established eligibility in the way the EFS terms require, and it holds the required records. Anthropic might audit those records, so marking runs only after they are in hand.

**Provisioning path.** The API flow creates a user profile when the customer has none and then marks it, with the same request as for zero data retention (ZDR). The two actions can also be combined into one request. For customers who buy API access from the platform, creation through the API is mandatory, since the Claude Console has no way to set `access_type`. That field is spelled `accessType` in the Java and PHP SDKs and `AccessType` in the C# and Go SDKs.